To have AI cut a long recording into clips from within Claude, a user supplies the footage, either as a video file or as a YouTube URL, and afterwards reads the clips and transcripts that come back. The Claude marketplace plugin offering this is OpusClip, whose listing states that it operates on user-provided footage.